Two tools are listed for the Claude marketplace plugin that gives access to math questions described as Diagnostic Questions. One of them is `search_questions` and the other is `get_questions`. The plugin that supplies this pair is Eedi, whose marketplace page on claude.com names the tools in a short list beneath its description and shows no others.